**Troubleshooting: organization webhook management requests fail (Claude API beta)**

*Symptom:* Admin API calls under `/v1/organizations/webhooks` don't succeed. These calls manage organization webhook endpoints, the URLs where Anthropic sends events about your organization. The feature is in beta on the Claude API, with beta header `webhooks-2026-10-07`.

**Check 1: Is the response a `404`?** That is what requests return when organization webhooks aren't turned on. Go through these questions in order and stop at the first yes:

1. Is HIPAA readiness enabled? Then the organization can't use organization webhooks, even if it would match the next case.
2. Can the organization use customer-managed encryption keys? Then it already has the feature.
3. Neither? Contact your Anthropic account team to request access. Having customer-owned storage alone doesn't grant it.

**Check 2: What kind of credential is the caller using?** It must be an Admin API key, an access token with the `org:admin` scope, or a personal or service account key scoped to the organization. Admin API keys can make all endpoint management requests. An `org:admin` token scoped to a workspace other than the organization's default workspace can make none of them, not even a list.

**Check 3: Do reads work while writes don't?** For personal keys, service account keys and the remaining `org:admin` tokens, the account's organization role sets the limit. The `developer` role can list and get endpoints. Creating, updating or deleting an endpoint, or replacing its signing secret, takes the `admin` role. An account with the `developer` role can therefore inspect an endpoint but can't change it.